`curl` tests a Claude Code LLM gateway connection from Bash or Zsh by sending a one-token Messages request directly to the gateway, your organization's proxy to the model provider. Export `ANTHROPIC_BASE_URL` and the credential variable in the shell first.

```bash
curl -sS -w '\n%{http_code}\n' -X POST "$ANTHROPIC_BASE_URL/v1/messages" \
  -H "Authorization: Bearer $ANTHROPIC_AUTH_TOKEN" \
  -H "anthropic-version: 2023-06-01" \
  -H "content-type: application/json" \
  -d '{"model": "claude-sonnet-4-6", "max_tokens": 1, "messages": [{"role": "user", "content": "."}]}'
```

For a gateway that expects keys in the `x-api-key` header, replace the `Authorization` header with `x-api-key: $ANTHROPIC_API_KEY`.